**Q: One entry in our renewal register has no renewal date. Can renewal-tracker read the contract, fill it in, and cancel if it's not worth keeping?**

It does none of those. The renewal-tracker skill in the commercial-legal plugin of Anthropic's claude-for-legal repository does not read contracts to find renewal dates; that happens at review time. An entry without a renewal date was added manually, and someone on your team needs to fill in the gap. The skill also does not cancel contracts, and it does not decide whether to renew. Its job is to surface the deadline and the business owner, so the team knows when a decision is due and whom to ask.